**The `Monitor` tool and its two sources**

`Monitor` is a built-in Claude Code tool in the TypeScript Agent SDK that runs a background source and delivers each event to Claude, so Claude can react without polling. With `command`, it runs a script and emits one event per stdout line. With `ws`, it opens a WebSocket and emits one event per text frame; this source requires Claude Code v2.1.195 or later. A call provides exactly one of the two.

```typescript
const input: MonitorInput = {
  description: "Watch the build log",
  timeout_ms: 300000,
  command: "tail -f build.log"
};
```